While a change rolls out, the work is to announce it with its reasons, train and support the people involved, watch adoption and deal with resistance; Anthropic's Operations plugin calls this the Execute stage. Afterward come measuring adoption and effectiveness, reinforcing the new behaviors, handling issues that linger and recording lessons learned, which is the Sustain stage. Both close out the four-stage assess-plan-execute-sustain framework in the plugin's `/change-request` skill.